**Q: Which Zoom plugin skills go together for a pre-join readiness check?**

Three, according to the "Probe SDK Preflight Readiness Gate" use case in the Zoom plugin, the partner-built Claude plugin in Anthropic's knowledge-work-plugins repository. The use case calls this list its skill chain, meaning the plugin skills it draws on:

1. `probe-sdk`
2. `zoom-meeting-sdk/web` or `zoom-video-sdk/web`
3. `zoom-general`

The middle entry is a choice between two skills, one for the web Meeting SDK and one for the web Video SDK. The other two entries, `probe-sdk` and `zoom-general`, appear in the chain whichever of those you pick.